Kwame shares a pull-request summary skill with his open-source co-maintainers. It works for him, but for one contributor, who isn't in auto mode, it aborts before Claude reads anything because no permission rule on her machine covers `gh`.

In Claude Code, commands injected with `` !`<command>` `` are permission-checked as the skill renders. Outside auto mode, any result other than allow aborts the invocation. Kwame pre-approves the unmatched commands with `allowed-tools` in the frontmatter:

```yaml
---
name: pr-summary
description: Summarize changes in a pull request
allowed-tools: Bash(gh *)
---

- PR diff: !`gh pr diff`
```

The pre-approval has limits. A command that matches a deny or ask rule still aborts. When only managed permission rules apply, `allowed-tools` isn't honored, and `/status` lists the skill under `allowed-tools ignored this session`. It is also ignored for certain Bash commands in repository folders that look bare.